**One of my background tasks came back stopped with `reason: "worker_restart"`, and I never stopped it. What happened? I'm on the TypeScript Agent SDK.**

On `SDKTaskNotificationMessage`, the notification for a background task that ended, `reason` explains why a resumed Claude Code process closed a task belonging to an earlier process. The value `worker_restart` tells you the process that was running the task restarted. It applies to Remote Control sessions and cloud sessions, and a cloud session on a self-hosted runner counts too. A notification with this reason has `status: "stopped"`.

```typescript
if (message.subtype === "task_notification" && message.reason === "worker_restart") {
  console.log(`${message.task_id} closed after a process restart`);
}
```

The `reason` field is optional and requires Agent SDK v0.3.273 or later.